Health, retirement and perks are harder to quantify, yet they count as one of four parts of total compensation, under the heading of benefits. The other three are base salary (cash), equity (restricted stock units or RSUs, stock options, or other forms) and bonus (annual target and signing). This four-part breakdown is the one used by the `/comp-analysis` skill in the HR plugin from Anthropic's anthropics/knowledge-work-plugins repository.